**Troubleshooting Claude Docs**

These entries cover common surprises in Claude Docs, where people and Claude write rich-text docs together.

**A chart shows old numbers.** Charts and diagrams that Claude builds in a doc don't update on their own, even when their data came from a connected app such as Salesforce or Google Sheets. Ask Claude to pull the latest data to refresh the chart.

**Claude won't edit the doc for me.** Claude works on a doc only at the request of a signed-in person, and it acts with that person's permissions. Someone who has only view access can't get Claude to make edits.

**Cmd+/ or Ctrl+/ doesn't open the shortcut list.** On keyboards where / is typed with Shift+7, such as German, Italian, and Nordic layouts, that combination is the numbered list shortcut. Press Escape to leave the text, then press ?. On other layouts, Cmd+/ (Ctrl+/ on Windows) opens the list whenever focus is inside the doc, including while you type and in a view-only doc.

**The wrong shortcut list appeared.** From the artifact panel's header, Cmd+/ (Ctrl+/ on Windows) opens the list for Claude itself, which doesn't cover artifacts. Move focus into the doc first.

**Tab won't leave the text.** Inside the text, Tab indents a list item, moves to the next table cell, or moves between title and body. Press Escape to get out, and press it again if the first press only closed the formatting toolbar or a pop-up. Focus normally lands on the doc tabs button at the start of the doc's toolbar, and further presses of Escape reach the artifact panel.